In-Client OAuth setup is the subject of step 3 in the Zoom Apps SDK 5-Minute Preflight Runbook, which ships with the partner-built Zoom plugin in anthropics/knowledge-work-plugins. The step asks the developer of a Zoom App to use the correct redirect/callback handling for the Zoom Apps flow. If state/PKCE handling is implemented, it should be validated. The app's scopes should be confirmed too, and the runbook says to re-authorize after scope changes.